**If I mark a tool `"anthropic/alwaysLoad": true`, will Claude Code's startup stall until my MCP server is ready? And is upfront loading then guaranteed?**

No to both. Putting `"anthropic/alwaysLoad": true` in a tool's `_meta` object makes Claude Code load that tool upfront, meaning Claude sees it without first finding it through tool search. The value gives Claude Code no reason to hold startup for your server.

Upfront loading isn't guaranteed because the person configuring your server keeps the final say. On Claude Code v2.1.287 or later, they can write `"alwaysLoad": false` in your server's entry in their MCP configuration, which defers all of its tools, including the ones you marked.